**Comparing the three sets of tools in the Natoma plugin**

The Claude marketplace listing for the Natoma plugin names 20 tools in one list. Sorted by subject, they form three sets that differ in size and in naming style.

| Subject | Count | Naming style |
|---|---|---|
| Atlassian and Jira | 5 | camelCase |
| Databases and collections | 8 | hyphens or a single word |
| Users and groups | 7 | underscores |

The Atlassian and Jira set is the smallest. It consists of `atlassianUserInfo`, `getJiraIssue`, `editJiraIssue`, `lookupJiraAccountId` and `addCommentToJiraIssue`. Each name begins in lowercase and marks every later word with a capital letter, the style known as camelCase.

Databases and collections account for the most tools. Six of the eight names are hyphenated: `list-collections`, `list-databases`, `collection-indexes`, `Collection-schema`, `insert-many` and `collection-storage-size`. The other two, `find` and `aggregate`, are single words.

Users and groups fall in between, with seven tools whose words are joined by underscores. Four have user or users in the name without mentioning groups: `Get_user`, `find_users_by_attribute`, `list_users` and `get_user_last_location`. Three mention groups: `list_groups`, `get_group` and `list_group_users`.

Capitalization is irregular in two places on the Natoma listing. `Collection-schema` and `Get_user` start with a capital letter, and the other 18 names start in lowercase.